In some Claude Enterprise organizations, claude.ai chats and projects can't be imported into Claude Desktop on a third-party provider (Claude Desktop on 3P) at all. What remains importable is the set of Cowork and Claude Code sessions stored on the user's computer, and only while import isn't restricted to specific organizations. The cause is that the import depends on member data export, a setting that can't be enabled when the organization is HIPAA-ready.